To run your own code when an email event occurs, and to bring in Claude at the moment that code needs a judgment, the email-agent demo in anthropics/claude-agent-sdk-demos has you write a TypeScript file that reacts to the event. Such a file is called a listener. The on-demand call that starts a Claude subagent from inside it is `context.callAgent()`, a path the demo's finance example marks as meant for when `callAgent` is implemented.